# Exercises With Answers: Judging Evidence in a Claude Eval Hill-Climb

Each exercise concerns a team that improves a Claude-powered app by hill-climbing: change the app, rerun a fixed eval, compare scores.

**Exercise 1.** The team plans to tune a retrieval instruction and wants to start round one today. The dashboard already shows a baseline score. What remains to be proven?

*Answer.* Two things, both before the first round: that the instruction is actually wired into what the eval runs, and that the headline number can be recomputed from raw per-case results. Otherwise the loop may optimize a disconnected mechanism or a mis-aggregated figure and ship nothing.

**Exercise 2.** After seeing a round's scores, an engineer proposes dropping several zeros that finished unusually fast with very few requests. What is wrong?

*Answer.* The timing. A score of 0 at a wall-clock time and request count far below the task's normal floor is a reasonable scrub condition, but the rule should be fixed before scores exist. Raw and scrubbed results are then reported together.

**Exercise 3.** A round raised the score, yet the mechanism engaged as often as before and nobody can point to flips in the traces that the change caused. Is it a win?

*Answer.* It should be distrusted. A delta with no behavior behind it is as likely noise or a measurement artifact as a real improvement.

**Exercise 4.** Patch A edits three files to test one theory of why cases fail. Patch B edits one file with three unrelated fixes. Which is a valid round?

*Answer.* Patch A, because a round carries one hypothesis however many places it touches. Patch B hides which fix helped or should be reverted. Patch A's best-case gain must still exceed the noise floor, or chance largely decides whether it is kept.